# Design note: classifying errors from the Claude API's Download File method

**Context.** Our service retrieves file content from the Claude API with Download File (`GET /v1/files/{file_id}/content`), part of the beta Files API. We want failed downloads logged under a precise label.

**Decision.** The label is taken from the response body field `error.details.error_code`, and the HTTP status is stored next to it.

**Reasoning.** The method has six specific error codes, and each one is delivered as the value of `error.details.error_code`. Status alone would merge most of them. We group log entries by code name as follows:

- *CMEK key codes:* `cmek_key_disabled` and `cmek_key_network_blocked`. Each is an HTTP 400.
- *Key creator and organization codes:* `claude_code_key_creator_not_member` and `organization_on_hold`. These are also HTTP 400.
- *File codes:* `file_not_downloadable` at 400 and `file_expired` at 404.

The grouping is ours and follows only the wording of the names. A handler that branched on status 400 could not tell `organization_on_hold` from `cmek_key_disabled`, and a prefix match on `cmek_key_` would hide which of the two CMEK codes occurred, so the full string is always recorded.

**Fallback branch.** Any Claude API method can return the general HTTP errors, and Download File is no exception. The handler therefore does not assume that every failure carries one of the six codes. When the response matches none of them, it logs the status and the body under a general label.